**Does asking Claude to summarize my conversation cost anything, and do I pay again each time I resend the summary?**

You pay once, for the call that writes the summary. With on-demand compaction on the Claude API (beta, header `compact-2026-09-04`), you send a Messages API request with `"compaction": {"type": "summarize"}` and get back a signed `compaction` block holding the summary. That summarization call is billed like any other request, and it counts against your rate limits in the same way. The response lists it in `usage.iterations` as the entry named `compaction`.

Later requests carry the block at the front of `messages` in place of the summarized turns. Resending it that way adds no compaction cost.